A product manager at a logistics SaaS company has installed a set of analytics commands and is looking at seven similar names. She wants to know which to run first and what follows.

The skills in the Product Tracking Skills plugin, listed in the Claude plugin marketplace, follow a structured lifecycle. Six of them run in this order:

```
/product-tracking-business-case
/product-tracking-model-product
/product-tracking-audit-current-tracking
/product-tracking-design-tracking-plan
/product-tracking-generate-implementation-guide
/product-tracking-implement-tracking
```

The sequence moves from a justification for stakeholders to a map of the product, an inventory of existing tracking, a tracking plan, SDK-specific patterns and finally generated code. The seventh skill, /product-tracking-instrument-new-feature, sits outside that initial run. She uses it later, as the product evolves, to update the tracking plan when features ship or change.